A product designer has a list of tiny annoyances in her app. Each would take a reviewer little time to approve, yet none of them ever wins a place in planning.

Work like this is where many startups pointed Claude Tag, which is Claude added to a Slack channel so a team can assign and steer tasks together. According to the Claude Tag guide for startups (November 13, 2026), many of the startups interviewed used it for "light and delight" features, or to remove papercuts that are quick to review but would otherwise not get prioritized.

The route is the guide's "Thread to PR" use case. The designer describes one papercut in a thread, in a channel such as #ux-papercuts or #design-polish, and Claude turns the thread into a draft pull request. Under the guide's starter instruction, a person reviews and approves it.